# Credentials in the self-hosted sandbox demos

The self-hosted sandbox demos in the GitHub repository anthropics/claude-quickstarts run Managed Agents sessions on infrastructure the user controls. A self-hosted environment is a work queue: a poller on the host claims sessions, and `on-work.sh` starts a sandbox for each one. Three credentials are involved, and each fails in a recognizable way.

**The environment key.** The user mints it in the Console, and the poller authenticates with it. When the key is neither in `.env` on an uncommented line nor exported in the current shell, `start.sh` says `set ANTHROPIC_ENVIRONMENT_KEY`. A key that is present can still draw a 401. Either it doesn't belong to the environment recorded in `claude-lock.json`, the lockfile where `ant apply` stores resource IDs, or `ANTHROPIC_BASE_URL` in `.env` names a different API host from the one `ant apply` used. The lockfile keeps that host as `origin.base_url`.

**The per-session token.** In `docker-memory/` and `openshell/` the sandbox authenticates with a token issued for one session. If the environment issues none, the sandbox would have no credential, so `on-work.sh` logs `carried no per-session secret` and exits 1. Memory needs that token, and the demos' runbook says to use `docker/` on such an environment. Because `docker-memory/` never puts the environment key in a container, its container log can show `failed to download skill`. That line is expected, since the skills API takes the environment key.

**The `ant` CLI credentials.** When `ant apply` prints `tracks resources on workspace X, but the credentials in use target Y`, the lockfile was written under another `ant` profile or org. Re-running with that profile through `--profile` resolves it. Deleting the lockfile also works, and it creates fresh resources in the current workspace.